Individual tools can be switched off in a Claude Managed Agents agent definition while the toolset itself stays in `tools`. A coding agent meant to work without the web lists `web_search` and `web_fetch` by name, each with `enabled: false`. Those items belong in the `configs` array, next to a `default_config` such as an `auto` permission policy, on the entry of type `agent_toolset_20260401`.

```ts
const agent = await client.beta.agents.create({
  name: "Refactoring Helper",
  model: "claude-opus-5-6",
  system: "You refactor code.",
  tools: [{
    type: "agent_toolset_20260401",
    default_config: { permission_policy: { type: "auto" } },
    configs: [
      { name: "web_search", enabled: false },
      { name: "web_fetch", enabled: false },
    ],
  }],
});
```